**Muting one person or everyone in the Zoom Video SDK for Web**

Muting or unmuting the whole session is a host operation in the Zoom Video SDK for Web, done with `muteAllAudio()` and reversed with `unmuteAllAudio()`. Calls that accept an optional user ID are separate: `muteAudio` and `unmuteAudio` change the state, and `isAudioMuted` reports it as a boolean. Audio itself begins with `startAudio`, which accepts optional options, and ends with `stopAudio`. The `Stream` object, fetched by `getMediaStream()` after joining, holds all of these.

```typescript
stream.muteAllAudio();   // host
stream.unmuteAllAudio(); // host
stream.muteAudio(userId);
stream.isAudioMuted(userId);
```